**Q: OpenShell blocked `ssh`, and L7 inspection can't read that traffic anyway. I figure the agent should propose `protocol: tcp`, maybe with `tls: skip`?**

No. NVIDIA's OpenShell Policy Advisor guide (v0.1.2) tells the agent never to propose `protocol: tcp` or `tls: skip`. Both choices bypass application-authority inspection, and they require an administrator to add the rule explicitly.

The guide covers this case a different way. When a client can use OpenShell's explicit proxy but its wire protocol is opaque to L7 inspection, as with `ssh`, `nc` and `git-remote-http`, the agent should omit `protocol` from the rule and retain default TLS handling.